**I've just had Claude generate an image for a client, and I'd love to get it to them without a lot of back-and-forth between apps. How would that work with the WeTransfer connector?**

First connect your WeTransfer account to the WeTransfer connector, which is listed as a plugin in the Claude marketplace. Then ask in the chat to share the image. The connector uploads the file to WeTransfer and returns a shareable download link that you can pass to your client, and you never have to leave the conversation. The same steps apply to any file from your chat: the listing names documents, images, exports and generated assets as examples.